"From one person to 80: Scaling a hypergrowth engineering org with Claude Code" is a session at Code w/ Claude 2026. Its subject is Base44, a company that began with a single engineer and later entered hyper-growth, and the way it scaled its engineering organization using Claude Code. The talk is described as going deep on the patterns that the team used at each phase of that growth. A recording of the session is offered for viewing.